**During an incident I edited a Claude Tag channel's instructions straight in claude.ai. The channel is in Terraform. Will my edit stick?**

Only until the next apply. Terraform reverts edits made in claude.ai or Slack to five Claude Tag settings: `enabled`, `instructions`, `model`, `environment_id` and `guest_policy`.

The outcome depends on your configuration. If the resource declares `instructions`, the apply puts the declared text back. If it doesn't, the apply clears the setting, the channel inherits it, and your edited text can't be recovered. Workspace resources work the same way. To make the fix last, write the new text into the resource's `settings` before anyone applies again, or list `settings.instructions` in the resource's `ignore_changes`. The Claude Tag API behind these resources is in beta and open to Claude Enterprise organizations only.